`POST /v1/messages` with a `drop_block` binding is the Claude API request used to measure preserved-thinking breaks, meaning replayed `thinking` blocks that no longer match the conversation before them. It needs a beta header, and `messages` holds the full history with the thinking blocks replayed verbatim.

```http
POST /v1/messages
anthropic-beta: thinking-binding-controls-2026-08-01

{"model": "<the target model>", "max_tokens": 4096,
 "thinking": {"type": "adaptive", "block_binding": {"prefix_mismatch_behavior": "drop_block"}},
 "system": ..., "tools": [...],
 "messages": [ ...the full history with thinking blocks replayed verbatim... ]}
```